Where does the connection to GitHub's tools get configured, and does a secret go with it? A developer of an escape-room booking engine is hunting for a password field while defining an agent that should open pull requests.

No such field is needed at that point. In Claude Managed Agents, an MCP server (an external server that offers tools to the agent) is declared in the agent's `mcp_servers` list. GitHub's is reached at `https://api.githubcopilot.com/mcp/`, and its entry has a type, a name and the address. As an argument to `client.beta.agents.create` in the Python SDK:

```python
mcp_servers=[{
    "type": "url",
    "name": "github",
    "url": "https://api.githubcopilot.com/mcp/",
}]
```

The OAuth credential lives in a vault passed to the session through `vault_ids`. If the environment uses `limited` networking, set `allow_mcp_servers: true` or add the server's domain to `allowed_hosts`; otherwise session creation fails with a 400 naming the blocked hosts.